"Building with the Claude API" on Claude Academy is intended for software engineers whose job requires integrating Claude into production applications. Chatbots, automation tools and AI-powered features are the kinds of projects it names, and it covers the implementation patterns that such projects need when they call Claude through the Claude API. The course is due to retire soon.